With one afternoon free, Diego wants to learn enough to expose his warehouse's stock levels to an AI application. He has started reading about connection setup and message framing and suspects he is spending time on the wrong thing.

For most developers, the most useful part of the Model Context Protocol (MCP) architecture is likely the data layer protocol, which describes how MCP servers, the programs that supply context, provide it to an AI application. The reason is that the MCP SDKs, which implement MCP in various programming languages, abstract away many concerns. Connection establishment and framing belong to MCP's other layer, the transport layer. Diego should begin with the data layer and its primitives, such as tools, resources and prompts, then turn to the documentation of his language's SDK for specific implementation details.